# Code review: user tagging and propagation in the Anthropic Python SDK

A pull request adds per-user OpenTelemetry tracing to a service that calls the Claude API:

```python
from anthropic import Anthropic
from opentelemetry import baggage, context

client = Anthropic(open_telemetry={"propagation": False})

context.attach(baggage.set_baggage("user.id", "dana@example.com"))
message = client.messages.create(
    model="claude-opus-5-6",
    max_tokens=1024,
    messages=[{"role": "user", "content": "Hello, Claude"}],
)
```

**Comment 1: the ID will be dropped.** A `user.id` entry in baggage (key-value pairs carried in the W3C `baggage` header) sets `user.id` on the request's API spans. The API throws away values that contain an email address, as a privacy protection. Send an opaque identifier.

**Comment 2: propagation is off.** `"propagation": False` stops the SDK from sending both trace context and baggage headers, though it still emits spans. The setting suits a service whose HTTP client instrumentation already sends those headers. This service has none, so remove it.

**Comment 3: the context is never detached.** Keep the token and release it in `finally`.

**Comment 4: the stated motive.** The author disabled propagation after seeing each request twice. Propagation controls headers only. A request's SDK span and API span have identical names, so compare span kind or `service.name` to see which is which. If a second library is tracing the SDK too, disable either that library's tracing or the SDK's, for example with `Anthropic(open_telemetry=False)`.

Revised version, with the same imports:

```python
client = Anthropic()

token = context.attach(baggage.set_baggage("user.id", "4f2a"))
try:
    message = client.messages.create(
        model="claude-opus-5-6",
        max_tokens=1024,
        messages=[{"role": "user", "content": "Hello, Claude"}],
    )
finally:
    context.detach(token)
```